**Allow for this task**

**Allow for this task** is an option that Claude Desktop 19.28495.1 or later can offer on third-party (3P) deployments, in the approval prompt in a task or chat, for a write tool of a built-in (bundled) MCP server that has no `toolPolicy`. It covers that tool until the user archives or deletes the task or quits Claude Desktop. In Claude Desktop 20.24353.0 or later, the approval can still apply after the user quits and reopens the app, for up to four hours after it was given, unless `mcpPersistentAlwaysAllowEnabled` is `false`.